Faster time-to-value in legacy code modernization comes from two places, in Anthropic's account. One is a set of approaches it calls proven, covering modernization, refactoring and the mitigation of technical debt. The other is Anthropic's ecosystem partners, who it says help supply comprehensive solutions that shorten time-to-value still more. Both claims belong to Anthropic's presentation of Claude Code for code modernization.